**Troubleshooting: `validate_document` rejects a compiled moderation rule**

The Claude Cookbook guide "Content policy enforcement with Claude" (published August 13, 2026, in Python) has Claude compile a written policy into JSON rules. Before a ruleset is used, `validate_document(doc, schema, context_schema)` checks it statically and returns its problems keyed by rule id. Here `schema` lists the fields extracted from content, and `context_schema` lists placement keys such as `state`.

A rule has an `id`, an `action` such as `block`, a `when` condition, and optionally a `scope`. Three kinds of mistake are caught.

*Symptom: `bad1.when: unknown field 'creative_has_disclamer' (available: [...])`.* The rule refers to a field that the schema doesn't define, in this case an invented and misspelled name. The bracketed list holds the real field names, including `disclaimer_present` and `disclaimer_text`.

*Symptom: `bad2.when: 'liquor' not in enum for 'ad_category': [...]`.* The field exists, but the value is outside its enum. The message prints the allowed set, where the matching value is `alcohol`.

*Symptom: `bad3.when: unknown field 'state'`.* This one is confusing because `state` is a legitimate key. It describes the placement, though, so it belongs in `scope`, and inside `when` the validator treats it as unknown. The failing rule looks like this:

```python
{
    "id": "bad3",
    "action": "block",
    "scope": {"field": "ad_category", "op": "eq", "value": "gambling"},
    "when": {"field": "state", "op": "eq", "value": "NJ"},
}
```

The fix is to move the `state` condition into `scope` and keep `when` for the violation found in the content.

Each message states where the problem is (rule id plus the part of the rule) and what the valid options are. During a live compile, these exact messages are sent back to Claude to fix. The guide's policy is synthetic and isn't compliance guidance.